**Q: I'd love for one Bedrock agent to hand work to other agents, maybe even to copies of itself. How is that described in the Anthropic Terraform provider?**

Use the `multiagent` block of `anthropic_beta_bedrock_agent`, the resource for a Managed Agents agent on Amazon Bedrock. The block requires a `coordinator` attribute, and `coordinator` is the only multiagent type that Amazon Bedrock supports. Its optional `agents` list names the agents that the coordinator may spawn as session threads, with 1–20 entries.

Each entry is an agent ID string, a versioned `{"type":"agent","id","version"}` reference, or `{"type":"self"}` to allow recursive self-invocation. In Terraform, a coordinator that may invoke itself looks like this:

```terraform
multiagent = { coordinator = { agents = [{ self = {} }] } }
```